`7844` is the outbound port, for TCP/UDP, that an MCP tunnel stack uses toward the tunnel edge. MCP tunnels on Claude Platform are in research preview. A firewall that blocks this port is one of the common causes of a tunnel that won't connect, alongside a missing, expired or miscopied `TUNNEL_TOKEN`. The cloudflared logs are the place to look first for either problem.